**Is there a short way in Python to just print Claude's answer as it's generated?**

There is. The Claude Python SDK has a simplified text streaming interface, `client.messages.stream`, which you use as a context manager, meaning inside a `with` block:

```python
with client.messages.stream(
    model=model,
    max_tokens=1000,
    messages=messages
) as stream:
    for text in stream.text_stream:
        print(text, end="")
```

The variables `client`, `model` and `messages` are your SDK client, model and conversation list. Each `text` value from `stream.text_stream` is a chunk of the reply, and `end=""` stops `print` from adding a line break after every chunk. This call doesn't take `stream=True` in the example, since that argument goes with `client.messages.create`.